`thinking-binding-controls-2026-08-01` is a Claude API beta, sent in the `anthropic-beta` header, that goes with the `thinking.block_binding` field. A gateway that accepts only known fields has to add both to what it allows: the field, and that beta value in the header. If it doesn't, its users can't choose `"drop_block"`, an option for thinking that fails the prefix check on Claude models with preserved thinking.